`{type: "adaptive"}` is the value that switches a Claude API request from extended thinking (a manual budget) to adaptive thinking (Claude decides how much to reason). Assign it to `thinking`, capitalized as `Thinking` in C# and Go, and send no `budget_tokens` alongside it. In the Python SDK:

```python
thinking={"type": "adaptive"}
```

Claude 4.6 and later models and Claude Mythos Preview support this mode. Where a model's thinking is always on or on by default, omitting the field is an alternative.